To shrink request bodies, the developer of a museum's exhibit management assistant plans to send all 180 tool definitions once, then leave them out of later turns on the theory that Anthropic now has the catalog on file.

That plan misreads the tool search tool, the Claude API feature that lets Claude find and load tools on demand. Anthropic runs it server-side, searches the tool definitions in the request in memory on each call, and stores nothing after the response. No saved catalog exists for the next turn. Each request therefore sends the same `tools` array: the search tool plus every definition marked `defer_loading: true`. A reference to a tool missing from that array causes a 400 error.

On data handling, tool search is eligible for zero data retention, with restrictions that apply to Covered Models. It is not eligible for HIPAA.